A person who has just made a first contribution to the Model Context Protocol (MCP) project and wonders how to gain more involvement and influence needs to know which roles exist, what each one is responsible for and what it takes to move up. A formal ladder running from first-time contributor through Core Maintainer answers those questions. That ladder was set out in SEP-2148, "MCP Contributor Ladder", created on 2026-01-15 and now preserved in Final status as a historical record.